**What's the right way to restart self-hosted Claude Managed Agents on Docker Compose after changing email config?**

Open a terminal that has no `ANTHROPIC_`, `CMA_`, `SSL_CERT_`, or proxy variables set. Use the same `COMPOSE_FILE` value or `-f` options that started the stack. Then recreate the server container and check its state:

```bash
docker compose up -d --force-recreate cma-server
docker compose ps cma-server
```

The second command should show `healthy`. If it doesn't, read the logs of the `migrate` and `cma-server` services:

```bash
docker compose logs migrate cma-server
```

Keep in mind that restarting a self-hosted Claude Managed Agents server fails a risk detection check that is running.